**I upgraded my SDK and kept using `client.beta.skills`. What type names should I put in my annotations now?**

On Anthropic SDK releases that no longer send the `skills-2025-10-02` header, the beta Skills namespace returns four types with beta names:

* `BetaSkill`
* `BetaSkillVersion` (named `SkillVersion` in PHP)
* `BetaDeletedSkill`
* `BetaDeletedSkillVersion` (named `DeletedSkillVersion` in PHP)

The data shapes match those from `client.skills`, whose types are `Skill`, `SkillVersion`, `DeletedSkill`, and `DeletedSkillVersion`. PHP developers should note that the two version types carry no `Beta` prefix.

This naming applies from Python SDK 1.2.0, TypeScript SDK 0.122.0, Go SDK 1.68.0, Java SDK 2.59.0, PHP SDK 0.45.0, Ruby SDK 1.67.0, and C# SDK 12.44.0. Earlier releases are typed to the old beta shapes.